Fatima manages remote development servers for a games studio. She wants each server to supply its own Google identity rather than receive anything from developers' laptops, and some laptops still run an older desktop app.

A launcher on the host, which starts the session, fits both needs for Code sessions over SSH with Claude Models on Google Cloud (Anthropic managed). With a launcher, Claude Desktop passes no credential. Fatima puts a credentials file on the host and has the launcher set `GOOGLE_APPLICATION_CREDENTIALS` to that file's path. The file should belong to an identity whose only role is `roles/claude.user`. A service account key is a long-lived secret, so it goes only on trusted hosts, readable only by the SSH user.

In Claude Desktop versions before 20.12914.0, SSH sessions with this provider work only with such a launcher or a helper script on the user's device.